**I'm fairly new to this. After streaming a Claude reply in Java, I'd like one complete `Message` object at the end. What are the steps?**

There are three, all using `MessageAccumulator`, the Claude Java SDK helper that assembles stream events into a finished message. First create it with `MessageAccumulator.create()`. Next hand it every event by adding `.peek(accumulator::accumulate)` to the stream. Finally, once the stream has been consumed, call `accumulator.message()`.

```java
MessageAccumulator accumulator = MessageAccumulator.create();
try (StreamResponse<RawMessageStreamEvent> streamResponse = client.messages().createStreaming(params)) {
    streamResponse.stream()
        .peek(accumulator::accumulate)
        .flatMap(event -> event.contentBlockDelta().stream())
        .flatMap(deltaEvent -> deltaEvent.delta().text().stream())
        .forEach(textDelta -> System.out.print(textDelta.text()));
}
Message message = accumulator.message();
```

The last line sits after the try block because `message()` throws unless the stream was read to its end. For `client.beta().messages()`, use `BetaMessageAccumulator`.